The secret manager identity of a self-hosted Claude Managed Agents server is a single identity, and it can read the whole prefix, which is the name prefix reserved for the server's vault credential secrets. One deployment therefore can't wall off one group's credentials from another's. Where two groups must not be able to reach each other's credentials, run a deployment per group, each with its own prefix or key vault and its own identity.